Last month the founder of a board-game companion app agreed that real player questions from the logs could be used to test its Claude-powered rules explainer. A developer has since narrowed them to seventy and is about to commit the file.

One check remains. The seventy questions are the inputs of an eval, a rerunnable scored test of the app, and they go to the founder for approval as representative of real traffic. When inputs come from production data, that same approval step is the point to confirm that the owner is comfortable with this exact set living in the repository. The earlier permission covered the logs as a place to draw from, before any cases were chosen.

The developer shows all seventy and asks both questions together. One alternative to committing the text is storing only identifiers in the repo and having the runner fetch the real inputs at eval time.